During code review at a home-care agency, one developer defends a shortcut. The visit-routing tool lists the day's patients inside its schema so that Claude can only choose among them. "It all travels in the same request as the prompt," he argues, "so what's the difference?"

The difference lies in how the Claude API handles each part under strict tool use, the mode enabled by `strict: true` that makes tool inputs follow a JSON Schema. The API compiles the `input_schema` and caches the compiled schema separately from message content, for up to 24 hours since last use. Those cached schemas do not receive the same protections for protected health information (PHI) as prompts and responses do.

Strict tool use is HIPAA eligible, but for this reason PHI must stay out of the schema. The fix is a plain string parameter, with the patient list moved into the message.